**A test runner that won't register after the update**

At a manufacturing company, the network administrator installs the firm's own root certificate on every server. One of those servers is the trial machine for a Claude Code self-hosted environment, where runners execute cloud sessions inside the company network (public beta on Team and Enterprise plans). It worked last week. Since he updated Claude Code on it, the runner can't register.

The company root certificate is the item to look at, because Claude Code v2.1.347 checks these certificates more strictly. When a test runner can't register, the remedy has two steps: get the certificate reissued, then replace the old copy with the new one. This belongs to the preparation for moving runners to v2.1.345 or later, so he sorts it out on the one runner in the test environment before updating the rest of the fleet.